**Delivery mode selection in the MCP Events client SDK**

Delivery mode selection is the step in which a client SDK for the Model Context Protocol (MCP) Events extension decides how a subscription receives its events. The non-normative client SDK guidance of SEP-3415 (created 2026-10-05, status Final) has the SDK intersect two sets: the `delivery` list that the event type advertises and the modes the client is configured to use. From the overlap it prefers webhook, then push, then poll. When none of the modes the server lists is usable by the client, the SDK raises `NoCompatibleDeliveryMode`.